**Picking a recording path by the output required**

Someone who wants Zoom-hosted MP4, M4A or transcript files once a meeting is over needs three things, according to the meeting-bots guide in the partner-built Zoom plugin for Claude: cloud recording settings, webhooks and the recordings REST API. A different requirement leads elsewhere. If audio and video files should belong to the bot, or an AI system has to process the meeting in real time, the guide's answer is raw recording through the Meeting SDK on Linux.